**What's the least I can put in `clientInfo` on a stateless MCP request? Can I skip it?**

You can't skip it. SEP-2575, the Model Context Protocol proposal created 2025-06-18, made `io.modelcontextprotocol/clientInfo` a required field in each request's `_meta`, where it identifies the client software. Its value follows the `Implementation` schema, which needs only `name` and `version`. Every other field of that schema is optional, so a minimal entry looks like this:

```json
"io.modelcontextprotocol/clientInfo": {
  "name": "my-client",
  "version": "1.0.0"
}
```

SEP-2575 is a Final proposal kept as a historical record, so consult the current MCP specification for the authoritative rule.